A family-history app has Claude read online obituaries and parish newsletters. To show users the text behind each summary, the developer downloads every page a second time with a separate script.

The second download is unnecessary. With the web fetch tool in a Messages API request on Claude Platform, the retrieved web content is returned in the API response. It arrives in a `web_fetch_tool_result` content block, as in this example from a streamed response:

```json
{
  "type": "web_fetch_tool_result",
  "tool_use_id": "srvtoolu_xyz789",
  "content": {
    "type": "web_fetch_result",
    "url": "https://example.com/article",
    "content": {
      "type": "document",
      "source": {"type": "text", "media_type": "text/plain", "data": "Article content..."}
    }
  }
}
```

The app can display the `data` text beside Claude's summary. What happens at the other end is a separate matter: the publisher of the fetched site might retain request data, including the URL and request metadata, according to its own policies.